**Questions and Answers: Allow Lists and Marked Entries in srt**

In Anthropic Sandbox Runtime (srt), a marked entry is a filesystem entry written as an object, such as `{ "path": "/work/*.env", "literal": true }`, which names a path and is never a glob pattern.

*How is a marked path resolved?* Relative paths and `~` resolve as they do for a string. Symbolic links are followed as for any path without glob characters, and a marked allow has no check for them. A final `/**` belongs to the name.

*Can an unmarked allow grant more than its pattern matches?* On macOS it can. An allow that is also the name of a path allows everything beneath it. With `allowWrite: ["/work/*"]`, a command may create a folder named `*` in `/work`, or rename one to that, and from the next command on write everything inside. With `allowRead` it can read everything inside, whatever a `denyRead` pattern covers there.

*Why does an embedder's log show `[object Object]`?* The four lists of `SandboxRuntimeConfig` are `FilesystemPathEntry[]`, that is `(string | { path: string; literal: true })[]`, and `getConfig()` returns entries in their original form. Joining a list into text compiles but prints that for a marked entry, while reading an entry as a string fails to compile. Use `typeof entry === 'string' ? entry : entry.path`.

*How does an embedder list what a command may write?* `writeRootsOf(getFsWriteConfig())` gives every such path. Rebuilding from `denyOnly` and `allowOnly` is the wrong approach, because `getFsReadConfig()` and `getFsWriteConfig()` hold marked entries in `literalDenyOnly`, `literalAllowWithinDeny`, `literalAllowOnly` and `literalDenyWithinAllow`, any of which may be absent when it has no entries. Pass those objects on whole.

*Does an empty `denyOnly` mean all reads are open?* It no longer means that nothing is read-denied.